**`archive` on the vaults namespace (Claude Managed Agents, Ruby)**

`archive` is a method under `client.beta.vaults` in the Anthropic Ruby SDK. Given a vault's ID as its positional argument, it archives that vault. Vaults are the objects in the beta Claude Managed Agents API that hold MCP server credentials, and their IDs begin with `vlt_`. The ID to pass is the one that `client.beta.vaults.create` returned.

```ruby
vault = client.beta.vaults.create(
  display_name: "Alice",
  metadata: {external_user_id: "usr_abc123"}
)
client.beta.vaults.archive(vault.id)
```